A team building an insurance claims assistant in Java logs the address of every outgoing Claude call at startup, so that operators can confirm where traffic goes. Their service uses the Claude Java SDK's `FoundryBackend`. After moving to the SDK release for Claude API version `2026-10-21`, the logging line points at a getter that no longer exists.

That release removes `getBaseUrl()` from `FoundryBackend`. Its replacement is `baseUrl()`, which reports the URL that requests are actually sent to. If the team set a base URL, that is the one returned; otherwise it is the URL built from the resource. In both cases it ends in `/anthropic`.

```java
// Before
System.out.println(backend.getBaseUrl());

// After
System.out.println(backend.baseUrl());
```

Any startup check that compares the logged address with an expected one should allow for the trailing `/anthropic`.